**Q: Finance moved us from prepaid credits to invoices last month. Did that disqualify us from Linked billing?**

No, both arrangements qualify. Linked billing, the Claude API beta in which your customers pay for your product's Claude usage through their own Claude organizations, requires that your organization pay Anthropic directly for its API usage. Prepaid credits count as direct payment, and so does invoiced billing.

The arrangement that rules you out is a cloud marketplace. If your Claude organization is billed through a marketplace instead of by Anthropic, it can't bill customers with Linked billing. Confirm that your invoices come from Anthropic itself before you start setting up the app in the Claude Console.